**Q: The Zoom plugin's rest-api skill has an examples folder as well as contact-center.md. My understanding is that I should take path names from the reference file and treat the examples as patterns only. Correct?**

A: That's correct. The Contact Center reference in the Zoom plugin for Claude, `contact-center.md`, says to use the file itself for endpoint discovery and inventory. It directs readers to `../examples/` for orchestration patterns and warns that the folder is not the canonical source of path names. The reference's own methods and paths are generated from the `paths` object of the official Zoom API Hub OpenAPI document. So when you need the exact path for an operation, such as `/contact_center/system_statuses/{statusId}`, take it from `contact-center.md` rather than copying it out of an example.